Some developers on Aisha's team type `opus`, some paste a dated model ID, and others work through Amazon Bedrock with its own ID format. She started listing every variant so her check would catch moves to Opus 5. A Claude Code PreModelSwitch hook (v2.1.251 or later), which runs before a requested model switch is applied, makes that list unnecessary.

The hook's matcher, the pattern that selects when it runs, is tested against the canonical name of the destination model, with any `[1m]` suffix ignored. Aliases, dated IDs and provider-specific IDs each resolve to one canonical name and match on that. A single line handles every spelling of Opus 5:

```json
"matcher": "claude-opus-5"
```

One exception applies: if Claude Code can't work out a canonical name for the target, it runs all PreModelSwitch hooks whatever their matchers say.